"The capability curve", a session at Anthropic's developer conference Code w/ Claude 2026 San Francisco, took as its premise a claim stated in its own description: "Frontier models are getting more capable, fast." Going by that description, the session covered two things, namely where the curve is going and what it means for developers building on Claude.